**What is the `estrg_` object in the Admin API, and how do I get rid of one in Python?**

That ID belongs to an External Storage, Anthropic's record of a bucket you own and connected for Enterprise Frontier Safeguards (EFS, in beta). It is not the Amazon S3 bucket itself, and deleting it removes nothing from the bucket. The Python call is:

```python
client = anthropic.Anthropic()

deleted = client.beta.organization.external_storage.delete(
    "estrg_01SDCCSbTxrXDpWc1phhtcfK"
)

print(f"id: {deleted.id}")
```

Check your organization's policy beforehand. While the policy lists this bucket, Anthropic refuses the delete, so remove the bucket from the policy first. Anthropic also refuses it while the bucket's status is `active`, meaning a workspace is set to use it. A delete can't be undone.